`artifactsEnabled` is a boolean managed-configuration key in Claude Desktop on 3P (third-party mode), available since version 4.16336.0 and shown in the app as "Allow Artifacts". Turning it on lets users open and change designs and slide decks. It does not by itself let them create new ones. For that, an administrator also turns on Design with `artifactsDesignEnabled`, Slides with `artifactsSlidesEnabled`, or both.